**Retrieving labels for files in Claude chats**

For a file that sits in a Claude chat, the Activity Feed's upload event is not the only place where its Microsoft Purview sensitivity label, such as Confidential, can appear. Under the beta that Anthropic announced on Dec 9, 2026 for eligible Claude Enterprise organizations, two endpoints can also return labels for files in chats. These are the Compliance API's file metadata and chat messages endpoints.